An engineer behind a code-review assistant has been asked to keep Claude's safety data in a Google Cloud Storage bucket that his company owns. His instinct is to create the bucket first and sort out permissions afterward.

Customer-owned storage, part of Enterprise Frontier Safeguards (EFS, in beta), keeps a workspace's Sealed Safety Data in a bucket in the customer's own cloud account. On Google Cloud the setup runs in the opposite order to his plan:

1. Check the Google Cloud organization policies. They must let the setup file, a Terraform file from the Claude Console, create its resources and give Anthropic access to the bucket.
2. Create and test the bucket.

The policy check comes first because a restrictive policy can stop the Terraform apply. Domain-restricted sharing, for example, halts it unless the required accounts are allowed. The Terraform file creates the bucket, so he doesn't make one by hand.